Creating a Claude Managed Agents session with async tools can fail even when the main agent's model supports them. A predefined agent listed by that agent may use a model without support, and it counts whether or not the session ever starts it. The `async_tools` support check looks at those listed models along with the agent's own model, taken after overrides are applied. An advisor's model plays no part in the check.